Management of MCP tunnels is moving from the Claude Admin API to the Claude API, where `/v1/tunnels` is the successor. Older integrations get a migration window, after which the superseded archive endpoint will be removed. A team auditing its code for affected calls should look for POST requests to `/v1/organizations/tunnels/{tunnel_id}/archive`. That path is the Admin API's Archive Tunnel endpoint, a beta endpoint that is marked deprecated.